**Hosts that no Claude Tag credential may reach**

Some hosts, Anthropic's own among them, are out of reach for every credential in a Claude Tag Bundle. The rule applies to two fields of a credential: `allowed_hosts` and `auth.token_endpoint`. When either includes such a host, the Claude Tag API, a beta available only to Claude Enterprise organizations, fails the request with status `400`. Removing the host is the remedy, and the response carries the code `credential_host_not_allowed`.